**Q: How would I lay out a grid of everyone's faces with the Zoom Video SDK? I'm stuck on working out how many columns to use.**

The `GalleryView` class in the custom video guide of the partner-built Zoom plugin for Claude uses a square-root rule. It shows at most `maxPerPage` participants, which defaults to 25, and sizes the grid like this:

```javascript
const count = Math.min(this.participants.length, this.maxPerPage);
const cols = Math.ceil(Math.sqrt(count));
const rows = Math.ceil(count / cols);

const cellWidth = this.container.clientWidth / cols;
const cellHeight = this.container.clientHeight / rows;
```

The container's width is split across the columns and its height across the rows, and each participant is rendered into a cell with `stream.renderVideo` at quality 2 (the scale runs 1 to 4). Both `addParticipant` and `removeParticipant` call `updateLayout()`, so the grid is recalculated whenever the participant list changes.